In a coding agent that hops between Claude models, a helper function deletes all earlier reasoning whenever the model changes. Another function keeps a separate history per model, rebuilt from what each was shown. The developer meant to protect each model from content it couldn't use.

Both functions should be removed. On the Claude API, replayed `thinking` blocks go through a prefix check, which confirms that the conversation before each block is unchanged. Stripping blocks on a switch, or rebuilding the history per model, is an ordinary prefix break, reported as `predecessor_missing` when blocks were taken from the middle. The reasoning is also gone for good when the conversation returns to the original model.

The protection was never needed, because the API already leaves out whatever blocks the current model cannot read. Keep one history and send the same `messages`, thinking blocks included, to every model.